**Q: A labmate mentioned "Dogs That Don't Bark" from Anthropic's Bio-Research plugin. Am I right that it's about finding research ideas in things that are missing?**

That's correct. "Dogs That Don't Bark" is Intuition Pump #7 in the plugin's scientific-problem-selection skill, where intuition pumps are systematic prompts that help scientists generate research ideas. This one asks why something doesn't exist or occur, on the premise that "Absence can be as informative as presence." Its example questions include why some catalytically inactive enzymes persist through evolution and why certain cell types don't exist in certain tissues. To apply it to your own work, the prompt asks: "What absence puzzles you in your field?"